At the end of building a Claude Code plugin, the user receives an account of what exists and what comes next. It names the plugin and its purpose, the components, the key files and what they are for, and the total file count and structure. Next steps cover testing, marketplace publishing if wanted, and iterating on usage. Claude also marks every todo complete and may optionally suggest extra components, integrations or testing strategies. These closing actions are set out in Phase 8 of `/plugin-dev:create-plugin`, from Anthropic's plugin-dev plugin.